An account manager at a design agency uses Claude through her company's Claude Enterprise plan for six clients. Her chats are all mixed together, and she keeps a text file of client background that she pastes into every new conversation. When a teammate covers for her, she forwards the file by email.

Projects fit her situation. A Project in Claude organizes conversations by topic, client or workflow, so she can create one for each client and hold that client's conversations there. Projects maintain context across conversations, which addresses the problem her paste-in file was solving. They can also be shared with team members, so the colleague who covers an account can be given the client's Project. If she later prefers to group work by task, such as proposals or reporting, organizing by workflow works as well.